A signed reconciliation gap is split into a size and a direction before it is plugged in TRES Finance. The size is `Math.abs(gap)`, passed as `amount`. A gap above zero gets `"INFLOW"` and any other gets `"OUTFLOW"`, following `gap > 0 ? "INFLOW" : "OUTFLOW"`. The plug's `hash` takes the form `plug_<assetId>_<walletId>_<timestamp_ms>`, and `new Date().toISOString()` supplies its `timestamp`. These are the rules that tres-recon-gaps, a skill of the TRES Finance plugin for Claude Code, applies when calling `createPlug`.